The participation levels in SEP-2149 (Final, created 2025-01-15) form four tiers for Model Context Protocol (MCP) Working Groups and Interest Groups. An Observer follows the work with read access, may attend meetings, and has limited discussion participation. A Participant contributes actively to discussions, can propose agenda items, and takes part in async votes. A WG Member is a sustained contributor with demonstrated expertise and is counted for quorum, in Working Groups only. A Lead/Facilitator provides operational leadership by setting the agenda, facilitating and escalating.